**Dialing effort down once the difficult part is over**

After the hard analysis in a long conversation is finished, an application may want Claude Fable 5.2 to think less on the remaining turns. Editing `output_config.effort` on the next request is the approach to retire, because a different mechanism makes the change while keeping prompt cache hits. The application sends a message with `role: "system"` instead. This beta feature is called per-message effort, and it can be used only on the platforms that support it.